A property listings platform uses Claude for two jobs from one Java service: tagging thousands of short ads, where spend matters most, and writing neighbourhood comparisons, where quality does. The developer wants one dial to turn per job.

The Claude Java SDK offers effort for this. `OutputConfig.Effort` has five values: `LOW`, `MEDIUM`, `HIGH`, `XHIGH` and `MAX`. Combining one with adaptive thinking, the recommended mode for Claude 4.6+ models in which Claude decides when and how much to think, gives control over the tradeoff between cost and quality. On Claude Opus 5.6, tagging requests could use `LOW` while comparisons use `HIGH`, with both settings placed on the `MessageCreateParams` builder:

```java
MessageCreateParams params = MessageCreateParams.builder()
    .model("claude-opus-5-6")
    .maxTokens(16000L)
    .thinking(ThinkingConfigAdaptive.builder().build())
    .outputConfig(OutputConfig.builder()
        .effort(OutputConfig.Effort.LOW)
        .build())
    .addUserMessage("Tag this ad: two-bedroom flat with balcony.")
    .build();
```